**An SSH session refused because of a jump host**

After an update, developers at a game studio report that Claude Desktop refuses SSH sessions to a build machine that is on the approved list. Oksana, the administrator, notices that all of them reach it through a bastion server.

The cause is a breaking change in v3.1623.0 (2026-10-20) for third-party (3P) deployments. The `sshHostAllowlist` setting (beta), the list of permitted SSH hosts, was extended to cover a session's jump hosts. Each `ProxyJump` host must be on the list, and so must the host in a `ProxyCommand` written in this form:

```
ssh -W %h:%p host
```

Hosts are matched by their `HostName`. Oksana adds the bastion's `HostName` to `sshHostAllowlist`, and the error on a refused session names the host to add.